Before proposing any price, the merchant agent in Anthropic's commerce-agents repository needs the listing's numbers: what it sells for now, what it costs, its `margin_pct`, the range it is allowed to move in, the two caps on movement, and its `demand_signal`. One tool supplies all of these. Under the pricing-promotions skill, Claude's first step for every listing is to read that tool, `get_pricing_context`.